`anthropic_beta_workspace` is a data source in the Anthropic Terraform provider, which is installed from the source address `anthropics/anthropic` and is in public beta. It represents a workspace together with the arguments that are still in beta. The type does not describe a separate kind of object: the workspace it represents is the same one that the `anthropic_workspace` type manages.

```hcl
source = "anthropics/anthropic"
```